**Q: Why does the Claude for Government setup wizard want a verified domain? And Anthropic already verified ours, so do I need to redo it?**

Claude for Government looks at the domain of a person's email address to decide which tenant that person belongs to. For that reason, at least one verified domain must be registered before anyone besides you, the tenant administrator doing the setup, can sign in.

You don't need to repeat Anthropic's work. If Anthropic already verified the domain you plan to use, move straight past the Domains step of the tenant setup wizard to the next step, which connects single sign-on.